Options Considered is the part of the `/architecture` skill's Architecture Decision Record (ADR) template where alternatives are assessed. The skill belongs to Anthropic's Engineering plugin in anthropics/knowledge-work-plugins. Each option gets a table with four dimensions, followed by pros and cons:

```markdown
### Option A: [Name]
| Dimension | Assessment |
|---|---|
| Complexity | [Low/Med/High] |
| Cost | [Assessment] |
| Scalability | [Assessment] |
| Team familiarity | [Assessment] |

**Pros:** [List]
**Cons:** [List]

### Option B: [Name]
[Same format]
```

Complexity is rated Low, Med or High, and every option repeats the same format.